**Q: Can I swap the `cma-server` value that our self-hosted Claude Managed Agents server puts in requests for something of my own?**

Yes. Set `inference.metadata.user_id`, and the server sends your chosen identifier in the request body field `metadata.user_id` in place of the `cma-server` label. The setting matters only where the server sends that field at all: calls to the Claude API, to Microsoft Foundry, and to model gateways that accept the same requests as the Claude API. Calls to Amazon Bedrock, to Claude Models on Google Cloud (Google managed), and to gateways with another request format never carry the field.